Sealed Safety Data stays unreadable to your team even when it sits in a bucket that you own. In Enterprise Frontier Safeguards (EFS, in beta), this category contains prompts, responses, and model reasoning, and it's encrypted in Anthropic's format for use in automated safety monitoring. A team that wants to read prompts and responses uses a different category, the Transcript, which Anthropic writes in a form the team can read.